**Finance tracks each of our business units as its own cost center. Does that push us into multiple Claude Enterprise organizations?**

Cost centers on one bill don't. The split along contract lines applies when business units need separate contracts with Anthropic. If your units merely account for their spending separately under one contract, that alone gives you no reason to run more than one organization, which is the boundary around members, groups, settings, and data in Claude Enterprise.

Where units do need their own contracts, run one organization per separate contract and treat each as its own rollout. The five rollout decisions repeat for every organization, so two contracts mean working through those decisions twice, and settings made in one organization don't apply in the other.